# Glossary for developers adopting Claude Sonnet 5.6

**Adaptive thinking.** The thinking mode that every Claude Sonnet 5.6 request uses; the model offers no way to switch it off. A request gets it by omitting the `thinking` field (`Thinking` in the C# and Go SDKs) or by sending `thinking: {"type": "adaptive"}`.

**Advisor tool.** A beta tool whose configuration names a model to serve as the advisor. When Claude Sonnet 5.6 handles the request, choosing Claude Sonnet 5.5 as the advisor produces a 400 error. A supported advisor has to replace it, and Claude Sonnet 5.6 itself qualifies.

**"Bound to a different conversation."** The 400 error that Claude Sonnet 5.6 gives a Messages API request, by default, when a returned thinking block no longer follows the same system prompt, tools, and messages that it originally followed. An identical request might go through on Claude Sonnet 5.5.

**`max_tokens`.** The request's output limit, spelled `maxTokens` in Java and PHP and `MaxTokens` in C# and Go. Thinking on Claude Sonnet 5.6 is charged against it.

**Progress updates.** What the model reports between tool calls. Claude Sonnet 5.6 returns these empty by default.

**`schema_enforcement_failed`.** A stop reason that Claude Sonnet 5.6 can attach to the rare response that doesn't match the schema supplied for structured outputs or strict tool use. Claude Sonnet 5.5 doesn't produce this value, and Amazon Bedrock reports the mismatch as an error in its place. An application should read the stop reason and deal with the failure before it parses the JSON or executes the strict tool call.